**Q: One of my MCP servers is essential from the very first turn. How do I get the Claude Agent SDK to have that server's tools fully loaded at the start?**

Add `alwaysLoad: true` to that server's config. In TypeScript:

```typescript
mcpServers: {
  filesystem: {
    command: "npx",
    args: ["-y", "@modelcontextprotocol/server-filesystem", "/Users/me/projects"],
    alwaysLoad: true
  }
}
```

Startup waits for that server's tools before Claude Code sends the init message, so the first turn has them at full schema, exempt from deferral by tool search (the feature for large tool sets). The wait has a cap of 5 seconds by default, adjustable in milliseconds with `MCP_CONNECT_TIMEOUT_MS`.

Remote servers have one exception: when a cached tool list exists, the server supplies its tools from it without connecting or holding up startup.